**Measuring what an Agent Skill costs in time and tokens**

Better output from an Agent Skill can come at a price, and tripling token usage for a large quality gain is not the same deal as getting higher quality for fewer tokens. To see which case applies, capture two numbers at the end of every eval run, both the with-skill run and the baseline run that it is compared against: tokens used and milliseconds elapsed. They go in that run's `timing.json` as `total_tokens` and `duration_ms`:

```json
{
  "total_tokens": 84852,
  "duration_ms": 23332
}
```